**Transport security in Claude Code Remote Control**

Remote Control links a Claude Code session on your machine to claude.ai/code or the Claude mobile app. Messages on that link travel through the Anthropic API over TLS, which is the same transport security that any Claude Code session uses. For authentication, the connection relies on multiple short-lived credentials. Each credential is scoped to a single purpose, and each one expires independently of the others.